`client.files` in the Anthropic Ruby SDK has five Claude Files API methods to know. `upload` sends a file and `download` fetches one that Claude generated. The other three are `list`, which lists files, `retrieve_metadata`, which gets a file's metadata, and `delete`, which removes a file. All of them are used without a beta header, because the Files API is out of beta, and they require SDK 1.64.0 or later.